**Q: I've been doing purchasing for years, so I have to ask: the inventory planner in Anthropic's small-business plugin does net out stock that's already ordered but hasn't arrived, correct?**

Correct. "Always subtract units on order" is one of the inventory-planner skill's rules for Claude, and it is built into the formula:

```
order_qty = target − stock_on_hand − units_on_order
```

The target is the stock needed for 60 days of selling plus the lead time, and both on-hand stock and inbound units come off it. There is one condition to watch. When the inbound quantity is unknown, the skill tells Claude to say that the number assumes nothing is inbound, so the owner knows the basis of the recommended quantity.